**Q: Can someone paste a full example of an MCP form field where the user picks one color, sees names like "Red", but the values are hex codes?**

That is a `TitledSingleSelectEnumSchema`, the Model Context Protocol (MCP) elicitation schema (version 2026-07-28) for a single choice with a display label on each option:

```json
{
  "type": "string",
  "title": "Color Selection",
  "description": "Choose your favorite color",
  "oneOf": [
    { "const": "#FF0000", "title": "Red" },
    { "const": "#00FF00", "title": "Green" },
    { "const": "#0000FF", "title": "Blue" }
  ],
  "default": "#FF0000"
}
```

The `oneOf` array sits at the top level of the field. Each entry gives the hex value in `const` and the color name in `title`, and the default is the value for Red. In a form-mode `elicitation/create` request, this object goes under `properties` in `requestedSchema`.